To keep requests small, the developer of an interactive fiction game strips the model's reasoning out of saved turns and tidies old dialogue before resending it. Players also get switched between models partway through a story.

Both habits need review before a move to Claude Opus 5.6. Messages API code migrating from Claude Opus 5.5, 5, 4.8, 4.7, 4.6, 4.5, 4.1, Claude Sonnet 5.5, or Claude Sonnet 5 should keep earlier turns unchanged and send every thinking block back. A thinking block is the part of a response that carries the model's reasoning. The game's cleanup pass has to go, so that saved turns are resent as they were, thinking blocks included.

The model switching has its own rule, which holds from any starting model: keep sending the full history when a conversation changes models. A story that moves onto Claude Opus 5.6 mid-scene still carries all its turns.